# Choosing a `context_token_threshold` for SDK Compaction

In the Anthropic Python SDK (0.74.1 or later), `tool_runner` can compact an agent's conversation, meaning that it swaps the history for a summary when token usage exceeds `context_token_threshold`, a key of the `compaction_control` parameter. This guide follows the ranges given in a Claude Cookbook tutorial of November 24, 2025. It applies to SDK-based compaction; on Opus 4.6, server-side compaction is the recommended choice.

**Does the work consist of separate items handled one after another?** Pick a low threshold, 5k to 20k tokens. Iterative tasks with clear boundaries and sequential entity processing fit this range. Compaction happens more often and little context builds up.

**Does the workflow move through several phases with a few large checkpoints?** Pick a medium threshold, 50k to 100k tokens. It balances keeping context against managing it, and it also suits workflows whose tool calls are expensive.

**Does the task depend on a lot of earlier history?** Pick a high threshold, 100k to 150k tokens. Fewer compactions leave more raw detail in place, and the price is a higher cost per call.

**Is it a general long-running task with no strong pattern?** The default of 100k tokens is a good balance.

One limit applies at the bottom of the scale. A threshold that is too low can be exceeded by the summary itself, which sets off another compaction. The tutorial's own value of 5,000 tokens was set for demonstration, so treat the ranges as guidelines and try several settings on the real workflow.